**When people say browser use is ZDR eligible but not HIPAA eligible, which API calls exactly does that describe?**

It describes calls to `/v1/messages`, the Messages API endpoint, made with the `browser` toolset. That toolset is Claude's browser use tool, which lets Claude work with webpages in a browser your application operates. A request includes it through this entry in `tools`:

```json
{"type": "browser_toolset_20260801"}
```

Two statuses apply to that endpoint and toolset combination. It is eligible for zero data retention (ZDR), with restrictions for Covered Models. It is not eligible for HIPAA: HIPAA readiness doesn't cover it, although requests that carry the tool are not blocked.